**Q: We're on Amazon Bedrock, and thinking works in our Messages API calls. I assume it's offered through Managed Agents there too?**

That assumption doesn't hold. For thinking, Claude's reasoning before it answers, Amazon Bedrock lists the Messages API only. The same goes for Amazon Bedrock (bedrock-runtime), Claude Models on Google Cloud (Google managed) and Microsoft Foundry.

Thinking through Managed Agents is listed as available, for all models, on three platforms: the Claude API, Claude Platform on AWS and Claude Models on Google Cloud (Anthropic managed). Claude Platform on AWS is a separate entry from the two Bedrock ones, so check which you're using.

On the three platforms that list it, Managed Agents keeps thinking always on and sets the configuration itself.